Each month Oleksandr, an accountant at a small manufacturer, describes his cost allocation formula to Claude in long paragraphs and then explains the layout of the company's report spreadsheet cell by cell. The formula already exists as a Python script and the layout as an Excel file, but he assumed that only written instructions could be packaged.

Custom skills for Claude can hold more than markdown. Alongside the required `SKILL.md` instructions, a skill directory can bundle scripts (Python, JavaScript or other executable code for complex operations), templates (pre-built files that can be customized, such as Excel or document templates) and resources (supporting data files, configuration or assets). Oleksandr's skill might look like this:

```
cost_allocation/
├── SKILL.md
├── scripts/
│   └── process.py
└── resources/
    └── template.xlsx
```

The script and the template can then be referenced and used during skill execution.